**What an `anthropic.session.turn` span contains**

`anthropic.session.turn`, the OpenTelemetry span for one agent turn in Claude Managed Agents, groups the work done during that turn. It holds an `anthropic.model_request` span for each model request and a span for each outcome evaluation. It also holds a tool span for each tool that the API runs, with some exceptions listed in the tool span reference. An example is `anthropic.tool_use bash`, which has `gen_ai.tool.name` = `bash`. A turn on another thread can appear nested inside as its own `anthropic.session.turn` span.